**The order of events in the SRE agent from Anthropic's Cooking with Claude webinar**

Anthropic's on-demand webinar "Cooking with Claude: Building an SRE Incident Response Agent" builds a site reliability engineering (SRE) agent on Claude Managed Agents. Its parts can be arranged as a sequence, from setup to review.

1. **A Skill is attached.** The developer uploads a Skill and attaches it to the Claude Managed Agent. The Skill's job in this build is to teach the agent the team's runbook conventions. A runbook is a team's written set of operational procedures.
2. **A webhook starts the work.** A webhook is an event notification sent from one system to another. Its payload is what the session is started from, and one API call is enough to kick off the agent.
3. **Custom tools handle the pull request.** The agent can open a pull request (PR), a proposed code change submitted for review, because custom tools give it that ability.
4. **A person decides.** The custom tools gate that action behind a human's final call. Gating a destructive action behind human approval is one of the things that the webinar sets out to teach.
5. **The trace is read.** All of this runs with full observability in the Console, and the webinar shows how to read the full session trace there.